**Matching the redirect URL during token exchange**

An exact match is required between two values: the redirect URL that a Zoom app sends in its OAuth token exchange and the redirect URL configured in the Zoom Marketplace. This is the first remedy listed for the "Invalid redirect" (redirect mismatch) error in the OAuth troubleshooting guide for the Team Chat API. That guide ships with the partner-built `zoom-plugin` in Anthropic's knowledge-work-plugins repository.